`POST /anthropic/v1/memory_stores/{memory_store_id}/archive` is the beta endpoint that archives a Claude Managed Agents memory store on Amazon Bedrock. A memory store is a named container for agent memories, and the ID of the one to archive goes into the path in place of `{memory_store_id}`. The operation is permanent: once a store has been archived through this endpoint, the archiving can't be undone.